**Five mistaken assumptions about the Claude API web fetch tool**

The web fetch tool gives Claude the full content of webpages and PDFs. These beliefs about it are wrong.

*"Status 200 means the page loaded."* A failed fetch also arrives in a 200 response. The body holds a `web_fetch_tool_result` block whose `content` has type `web_fetch_tool_result_error` and an `error_code`, and Claude continues the turn after receiving it.

*"Every fetch reads the live page."* Results are cached automatically for performance and to avoid redundant requests, so they can lag behind the site, and the caching behavior may change over time. Setting `"use_cache": false` fetches fresh content at the cost of higher latency. It needs `web_fetch_20260309` or later, which Azure-hosted Microsoft Foundry deployments don't support.

*"`unsupported_content_type` blocks other file types."* Text, HTML and PDF are supported, and unsupported types produce this code, but the supported set can grow without notice. It is not a dependable barrier.

*"Any URL in the request is fetchable."* A URL found only in the system prompt, only in Claude's output, or only in results from other server-side tools (code execution, the MCP connector, tool search) cannot be fetched. Copy a system prompt URL into a user message to enable it.

*"So a URL Claude wrote can never qualify."* Client-side tool results count as a source by default, even when they echo Claude's text, as a command printing its input does. To exclude them all:

```json
{
  "type": "web_fetch_20260318",
  "name": "web_fetch",
  "url_sources": { "client_tool_results": { "type": "none" } }
}
```